# Worked Example: A Tool Call That Crosses a Rolling Upgrade

This example follows the ephemeral workflow (no state kept on the server) of Model Context Protocol proposal SEP-2322, created 2026-02-03. The proposal is Final, and the current MCP specification is authoritative for later changes. In this workflow a server MAY answer any client-initiated request with an `InputRequiredResult`, an incomplete response that MAY carry `inputRequests` and MAY carry `requestState`.

**Call 1.** An instance running the old tool version requests "github_login" and "google_login".

**Call 2.** The client retries with both answers, but reaches the new version, which replaced "google_login" with "microsoft_login". The server asks only for what is missing and places the "github_login" answer in `requestState`, which spares the user a repeated prompt. The values below are illustrative.

```json
{
  "jsonrpc": "2.0",
  "id": 2,
  "result": {
    "resultType": "input_required",
    "inputRequests": {
      "microsoft_login": {
        "method": "elicitation/create",
        "params": {
          "message": "What is your Microsoft login?",
          "requestedSchema": {
            "type": "object",
            "properties": { "name": { "type": "string" } },
            "required": ["name"]
          }
        }
      }
    },
    "requestState": "foo"
  }
}
```

**Call 3.** The client sends the new answer together with the state. It MUST return exactly the string it received and MUST NOT inspect, parse, modify or assume anything about it.

```json
{
  "jsonrpc": "2.0",
  "id": 3,
  "method": "tools/call",
  "params": {
    "name": "get_weather",
    "arguments": { "location": "New York" },
    "inputResponses": {
      "microsoft_login": {
        "action": "accept",
        "content": { "name": "example-user" }
      }
    },
    "requestState": "foo"
  }
}
```

The server now reads "github_login" from the request state and "microsoft_login" from `inputResponses`, and it returns a complete response. The "google_login" answer from call 2 had no effect, because the new version no longer needs it. Had the first response contained no `requestState`, call 2 would have been required to leave the field out.